The launch checklist for a veterinary chain's reordering assistant has one line left: "confirm it runs where we host it." The assistant has Claude open supplier websites and fill carts with bandages and pet food.

That job belongs to the browser use tool, the toolset `browser_toolset_20260801`, which lets Claude act on webpages in a browser your application runs. Confirming availability takes two checks, one for the platform and one for the model, because only select models support the tool and each platform has its own list. Claude Sonnet 5.6, for example, supports it on the Claude API but is missing from the Amazon Bedrock list, which is separate from Amazon Bedrock (bedrock-runtime).

The API matters as well. The tool is offered through the Messages API, and Claude Managed Agents doesn't have it. The chain's developer declares it in the request's `tools` array:

```json
{"type": "browser_toolset_20260801"}
```